**Request-body notes for Sentry write calls**

The `sentry-api` skill in Anthropic's claude-tag-plugins repository gives body shapes and cautions for writes to the Sentry REST API. In these notes `{org}` and `{project}` are slugs.

**Metric alert rule.** This type sets a threshold on an aggregate and is scoped to the organization. It is posted to `/api/0/organizations/{org}/alert-rules/`:

```
{"name","dataset","query","aggregate","timeWindow","thresholdType","triggers":[{"label","alertThreshold","actions":[...]}]}
```

**Issue alert rule.** The other alert type is rule-based and per project. It goes to `/api/0/projects/{org}/{project}/rules/` with `conditions[]`, `filters[]`, `actions[]`, `frequency` and `actionMatch`.

**Client key.** Keys (DSNs) are listed at `/api/0/projects/{org}/{project}/keys/`, each exposing `dsn.public`, `dsn.secret` and `rateLimit`. To activate, deactivate or rate-limit one, PUT to `/api/0/projects/{org}/{project}/keys/{key_id}/`:

```
{"isActive":bool,"rateLimit":{"count","window"}}
```

**Release.** `POST /api/0/organizations/{org}/releases/` takes `version`, `projects` as slugs, `dateReleased`, and `refs` entries made of `repository`, `commit` and `previousCommit`. Posting to the release's `commits/` path is not available, since `/api/0/organizations/{org}/releases/{version}/commits/` only answers GET. The `commits` / `refs` arrays on the create or update body attach commits instead.

**Issues.** Two cautions apply. An issue `DELETE` is processed asynchronously and is irreversible. A bulk PUT to `/api/0/organizations/{org}/issues/` that selects with `query=` rather than `id=` changes all matching issues, so the skill's reference advises running a GET beforehand to confirm what the query covers.